Whether an SSH host delivers input to its commands can be checked by piping a word through `ssh` into `cat`. Seeing `hi` come back from the line below confirms that input arrives:

```bash
echo hi | ssh user@build01.corp.example.com cat
```

It belongs in a terminal on the user's device, with the example user and host name replaced by real ones. This check serves the Claude Desktop SSH remote session error `Commands on <host> get no input`, whose code is `[EXEC_NO_INPUT]`.